Before she suggests a new tool to her team, engineering lead Naledi wants to watch it finish a whole job. Short clips of code generation tell her little about debugging or testing, and she also wants some idea of what happens inside the tool.

The on-demand Anthropic webinar "Claude Code in an Hour: A Developer's Intro" addresses both wishes. It walks through how Claude Code, which takes on coding work delegated from the terminal, actually works under the hood. It also includes a live demo in which Claude Code tackles a real development task end to end.

The demo follows one complete task through exploring code, debugging, testing and shipping a commit. Naledi can therefore see the work from the first look at the code to the committed change, and compare it with how her team handles the same steps.